A freelance copywriter, Odile, has been hired to write proposals and LinkedIn posts for a client. She wants to see examples of text rewritten to fit a brand, and the rules for how tone shifts between formats.

Her client uses Brand Voice, Tribe AI's plugin for Claude Cowork, and the material she wants sits in its `brand-voice-enforcement` skill, which orchestrates writing content against brand guidelines. The skill has two reference files:

```
skills/brand-voice-enforcement/references/
├── before-after-examples.md
└── voice-constant-tone-flexes.md
```

`before-after-examples.md` holds content type transformation examples. `voice-constant-tone-flexes.md` holds the "We Are / We Are Not" framework, which Tribe AI describes as giving Claude a clear operating boundary, together with a tone matrix. Odile reads the first file for examples and the second for the voice boundary and tone rules.